**Q: I'm new to this and want text to appear as someone talks into the browser mic. Can Zoom Scribe do that, and how much audio should I send at a time?**

It can approximate it through browser microphone pseudo-streaming, in which short repeated chunks are uploaded through the async fast-mode wrapper (the backend returns a request ID and the frontend polls). The Scribe runbook in the partner-built Zoom plugin for Claude recommends starting with `5 seconds` per chunk, accepts `5-10 seconds`, and keeps only `2-3` chunks in flight at once. That cadence gives incremental transcript updates without one long browser request. The runbook warns that this is not the default production solution for live transcription. It prefers `rtms` for a live-audio product or true continuous low-latency media.